**Prompt review: asking Claude for a portfolio webpage**

Submitted prompt:

```text
Make me a nice portfolio website.
```

**Comment 1: no material to build from.** The prompt should tell Claude to use the uploaded resume and project files, so that the page rests on the author's real career.

**Comment 2: "nice" is not a design direction.** State preferences in concrete terms. "Sophisticated and editorial" gives Claude a target. A quality benchmark, such as "premium SaaS product" or "top-tier consulting report," sets the level of polish expected.

**Comment 3: nothing is ruled out.** Telling Claude what to avoid moves it off default choices. Generic layouts, AI-looking gradients and excess symmetry are candidates, as are instructions like "avoid generic corporate blue" and "don't use default typography."

**Comment 4: no expert framing or self-check.** Casting Claude as a domain expert helps the design, and so does asking it to grade and refine its own work against high quality standards.

**Comment 5: publishing is missing.** An author who wants the site online should say that deployment guidance is needed, and a beginner should ask for exact steps that require no coding knowledge.

Revised prompt:

```text
Build a portfolio HTML page from my uploaded resume and project files.
I want something sophisticated and editorial. Avoid generic layouts,
AI-looking gradients, too much symmetry and default typography.
Approach this as a senior designer would, then grade your result
against high quality standards and refine it. Afterward, walk me
through publishing it live with exact steps that need no coding
knowledge.
```